**/competitive-brief**

`/competitive-brief` is a skill included in the Product Management plugin for Claude Cowork. It creates a competitive analysis brief, and its scope can be set in two ways: one or more competitors, or a feature area. As one of the plugin's market-analysis skills, it arrives already structured to build a matrix and score gaps, and it serves as a starting point that a team can customize.